**Hand-over comparison: rows and figures**

The hand-over comparison of a measured latency search on a Claude API workload sets several setups side by side: the two results (the fastest eligible at no more than today's cost per task, and the fastest eligible within the cost limit), the configurations tied with them, and the baseline. Each one is shown with its seconds at the chosen percentile, its second wait where the workload has one, its quality, its cost per task, and the number of full passes over the eval behind it.